A Mac that can already open the iOS Simulator pane in Claude Code Desktop isn't necessarily ready for iPhone Duo testing, because the two have different version floors. The pane, which is in public beta on macOS, runs on Claude Desktop v1.24012.0 or later, while an iPhone Duo simulator needs the newer v4.29.0 or later. If your version falls between those numbers, choose **Claude > Check for Updates…** from the menu, and restart Claude Desktop afterward.